**Our production web host is called `webprod01`. Will Claude Code's auto mode recognize it as production?**

Not by default. The auto mode classifier counts a host or namespace as a sensitive remote target when its name contains `prod` or `production` as a whole word. A name like `prod-db` qualifies, while `webprod01` doesn't, because there `prod` is buried inside a longer string. To cover hosts named your way, list them in the Sensitive remote targets entry of `autoMode.environment`, which says which namespaces, hosts, or containers count as production:

```json
{
  "autoMode": {
    "environment": [
      "$defaults",
      "Sensitive remote targets: webprod01, plus any host or namespace with prod or production as a whole word in its name"
    ]
  }
}
```